**MCP Inspector secret storage**

The MCP Inspector, which tests and debugs Model Context Protocol (MCP) servers, stores OAuth tokens, OAuth client secrets and stdio `env:` values in the OS keychain when one is available. Some machines have no keychain: Linux without libsecret or a Secret Service, headless and SSH sessions, Termux, and containers with a mounted volume. On those, the Inspector writes the secrets to `~/.mcp-inspector/secrets.json`, and that file is unencrypted unless a key is supplied. Keeping secrets in memory only is also possible.